# Decision guide: reviewing Claude Tag's scheduled work

Claude Tag can hold standing work in Slack channels: routines, which a channel listing reports as scheduled jobs and watches. There are two ways to review this work, and the right one depends on your role and your question.

| Your situation | Where to look |
| :- | :- |
| You are an Owner and need a view across the organization | The **Scheduled work** tab of the Activity page |
| You are in a channel and want its standing work | Ask Claude in the channel |
| You need to know who set up a routine | **Created by** in the routine's **View details** dialog |
| You need to know who asked for one particular action | The attribution on that action |

**Choose the Scheduled work tab for breadth.** It lists the routines set up in channels throughout the organization. A **Scope** filter narrows the list, and each row has a **⋮** menu with actions such as **View details**, **Pause** or **Resume**, and **Delete**.

**Ask in the channel for a local view.** Anyone in the channel can write:

```text
@Claude what triggers do you have set up in this channel?
```

Claude replies with the channel's scheduled jobs and watches, and anyone there can ask it to disable one. Because routines run with the channel's credentials, this listing is also the permission picture for that standing work.

**Know the limit of both views.** **Created by** names the member who set up a routine. No per-action log records every task and its requester, so a single action must be traced to its source through its attribution.